The `data/` directory of a breakout (an agent scenario for attendees) in Anthropic's agent-sdk-workshop repository holds its mock data. It starts out empty in a new breakout. The author drops in JSON files that match the tool categories the agent will use. The shapes that these JSON files should follow are described in `02-breakouts/freeform/data/README.md` inside the repository.